**How many places do I have to check in the Compliance API to cover Claude in Chrome?**

Three. A Claude in Chrome conversation can be a local session, a remote session, or a chat, so querying a single endpoint family can miss some of them.

The `product_surface` value `claude_in_chrome` covers the local portion: sessions from the classic side panel and scheduled shortcuts, running on the user's machine and returned by `/v1/compliance/apps/sessions/local`. Coverage of that surface is in beta. Remote sessions come from `/v1/compliance/apps/sessions/remote`, and chats come from the chat endpoints. One Compliance Access Key with the `read:compliance_user_data` scope works for all three. The session endpoints require a Claude Enterprise organization.